**`messages().createStreaming(params)`: return types by client**

`messages().createStreaming(params)` in the Anthropic Java SDK returns a different type for each kind of client.

| Client | Return type |
| --- | --- |
| Synchronous | `com.anthropic.core.http.StreamResponse` |
| Asynchronous | `com.anthropic.core.http.AsyncStreamResponse` |

Both types deliver a Claude response as chunks, the pieces that can be handled one by one on arrival. For a message stream, a chunk has the type `com.anthropic.models.messages.RawMessageStreamEvent` in either mode.

```java
import com.anthropic.core.http.AsyncStreamResponse;
import com.anthropic.core.http.StreamResponse;
import com.anthropic.models.messages.RawMessageStreamEvent;
```